Quiz-night hosts use an app that needs snappy answers, so on Claude Opus 5 it requests the quicker option and sends a special header. The developer is moving both the Messages API calls and a Claude Managed Agents agent to Claude Fable 5.2.

The option is fast mode, set with `speed: "fast"`. On Claude Opus 5 it is a research preview that needs the `fast-mode-2026-02-01` beta header. Claude Fable 5.2 supports it in Messages API requests on the Claude API without the header, and requests that still send the header keep working. Claude Mythos 5.2 also supports fast mode in Messages API requests with no header.

The agent is handled differently: remove `speed: "fast"` in Claude Managed Agents. Remove it too whenever the fast mode availability list doesn't include the model being moved to.